**Do I have to repeat workspace settings on every channel?**

*We've configured Claude Tag for our workspace and we have dozens of channels. Please tell me I don't need to copy the same setup into each one.*

You don't need to. Claude Tag settings target one of three scopes: all of Slack, one workspace, or one channel. Scopes inherit downward, so a channel gets its workspace's settings plus any settings of its own. Put what every channel in the workspace needs at the workspace level. When one channel needs something extra, add it on that channel, and the channel will have both its workspace's settings and the addition.